**Worked example: turning a blocking Claude call into a stream in C#**

A console tool written with the Anthropic C# SDK asks Claude a question and prints nothing until the entire answer is back. It currently looks like this:

```csharp
using System;
using Anthropic;
using Anthropic.Models.Messages;

AnthropicClient client = new();

MessageCreateParams parameters = new()
{
    MaxTokens = 1024,
    Messages = [new UserMessageParam { Content = "Hello, Claude" }],
    Model = Model.ClaudeOpus5_6,
};

var message = await client.Messages.Create(parameters);
```

The developer wants output to be handled while it is still arriving. Streaming does that: the response is delivered as a series of chunks, and the program can act on each chunk the moment it comes in.

The namespaces, the client and the request object need no edits, since `CreateStreaming` accepts the same `MessageCreateParams` type as `Create`. Only the last statement changes:

```csharp
await foreach (var message in client.Messages.CreateStreaming(parameters))
{
    Console.WriteLine(message);
}
```

`CreateStreaming` returns an `IAsyncEnumerable`, the .NET interface for sequences consumed asynchronously. That is why the single `await` became `await foreach`. The loop variable now holds one chunk per pass, not the finished message.

The method name follows a convention that holds across the SDK. Any method that streams ends in `Streaming`, and the suffix is present even on methods with no non-streaming counterpart. On the wire, such methods generally correspond to responses sent as server-sent events (SSE) or JSON Lines (JSONL).